Deciding what Claude may do unprompted in Claude Code, what needs a confirmation and what is forbidden all happens in one place in the settings. The permission mode that new sessions start in is chosen there as well. A developer can write this configuration in a user, project or local settings file, and an organization can deploy it through managed settings. The object that holds it is named `permissions`, and it has no value by default.